**Q: I keep seeing the name Reversia in connection with Claude. What does the company actually do?**

Reversia is a Paris-based startup that translates online stores. Its e-commerce translation platform is built on the Claude Platform, and its app is fully native to Shopify, so merchants manage everything from within the Shopify admin they already use. According to Anthropic's case study on the company, Reversia translates every piece of a merchant's store. That covers product descriptions, collections, blog posts, navigation, metadata for search engine optimization (SEO), and the structured data fields that power modern Shopify storefronts. The case study lists Reversia's industry as ecommerce and its location as EMEA.